**Why the same feature saves tokens in one app and adds cost in another**

Two agents can turn on an identical Claude API setting and see opposite effects on their token use. One avoids many model round trips and keeps bulky tool results away from the model, so it comes out far ahead. The other has little to avoid, yet it still bears the modest fixed price of container startup and script generation. The setting is programmatic tool calling, in which Claude's code calls tools within a code execution container (`code_execution_20260120` or a later tool version). Workload shape accounts for the difference between the two agents.